A caption that reads like a brand account, rather than like the person who owns the business, is what makes owners abandon a social content skill; wrong graphics are not the cause. To keep one correction from having to be repeated, a shared voice profile carries it across every skill. This account of voice fidelity as the stated adoption barrier comes from `reference/gotchas.md`, the gotchas file of Anthropic's social-content-engine skill in the small-business plugin.